**I've used the Claude Admin API for a long time, and it always rejects requests to remove or demote an admin. Our roster-sync script counts on that as a safety net. Still fine?**

No, that safety net can no longer be trusted. On January 7, 2027, the Admin API became able to manage admins in most Claude Console organizations. Requests to remove an admin or to change an admin's role used to fail, and they can now succeed. If your script copies membership from another system and that system omits an admin or lists a different role, the request it sends may now take effect. Check exactly what the script sends for each of your admins.